**What do I get back when I fetch a session thread?**

*New to Claude Managed Agents. I assumed that retrieving a thread from the Claude API would hand me the whole session object. Is that right?*

It returns a different object. The beta Get Session Thread endpoint, `GET /v1/sessions/{session_id}/threads/{thread_id}`, responds with a `BetaManagedAgentsSessionThread`. That object stands for an execution thread within a `session`, so it describes one thread and not the session as a whole.

The distinction matters because a session can hold several threads: one primary thread and any number of child threads, including none. In the documented example response, the object is labeled `"type": "session_thread"`, carries its own `id`, and points back to its session through a `session_id` field.